`mpy_repl.repl_reset()` sends `machine.reset()` through the MicroPython REPL, and the m5-onboard skill in Anthropic's cwc-makers plugin uses it for post-install reboots on native-USB ESP32-S3 boards. `install_apps.py` already calls it. The skill explains that the hard-reset pulse (DTR=False, RTS=True, 100ms, RTS=False) works only on UART-bridge devices. On native USB, DTR/RTS aren't wired to EN/GPIO0, so the pulse is a silent no-op: the new files will be on disk, but the old code will still be running.